**Does the AWS route affect document-grounded answers?**

A company with an AWS account might call Claude through Claude Platform on AWS in one project, Amazon Bedrock in a second, and Amazon Bedrock (bedrock-runtime) in a third. When any of these projects needs responses that users can verify against the original documents, the same capability is on hand. Messages API requests on each of the three routes can use citations, which return the supporting passages, and all models are covered.